An onboarding guide opens with a table of contents so that a reader can turn to the detailed part when it becomes relevant. Agent Skills use the same idea: one file gives Claude an overview and points to more detailed materials, such as a form-filling guide, which Claude reads only when a task needs them. The overview file is `SKILL.md`, and this way of organizing a Skill is called progressive disclosure.